Helen's team is moving its customer-support product from calling Anthropic directly to using Claude through AWS. One job registers each new client and stores the returned ID, and she needs to know where it should point after the move.

On Claude Platform on AWS, the beta Create User Profile call is a POST to an address that includes the AWS region:

```
https://aws-external-anthropic.$AWS_REGION.api.aws/v1/user_profiles
```

`$AWS_REGION` stands for her region. The path `/v1/user_profiles` is unchanged from the direct Claude API, and so are the JSON body (`external_user_details`, `metadata`, `name`) and the header `anthropic-version: 2026-10-21`. Helen can keep her payload-building code and swap the host. Authentication changes as well: the AWS call is signed with AWS SigV4 credentials instead of carrying a bearer API key.